Threads are the units of work in a Claude Code project: Claude starts one for each task, and they run in parallel. You can check on them and steer them from your phone. A thread is a cloud session unless you let Claude run it on your computer, and cloud threads continue after you close your laptop. Projects is in public beta on Pro, Max, Ultra, Team, and Enterprise plans.